**In my coordinator's prompt, how should I refer to its own copies? I wrote "delegate to self" and wasn't sure.**

Use the coordinator's own name. In a Claude Managed Agents multiagent session (beta), the roster entry `{"type": "self"}` lets the coordinator spawn copies of itself, and the coordinator sees that entry listed under its own `name`. For a coordinator named "Engineering lead", write something like "give each independent change to an Engineering lead copy". Its `description` should also serve that listing, for example: "A copy can be spawned to own one independent change." Don't create an agent named `self` to match your wording, since no roster agent should carry that name, and names must be unique across the roster.